The security-guidance plugin for Claude Code has three review layers: per edit, end of turn, and commit or push. Each layer can be extended by adding your own rules, and each can be disabled independently of the others. The built-in checks cannot be removed individually. For the per-edit layer, which pattern-matches the content Claude writes to files, custom patterns go in a `security-patterns.yaml` file.